**New to running Claude Managed Agents on our own servers. How do I get JSON logs, and why don't I see the error text when a request fails?**

Three settings in the `logging` section of the self-hosted server's YAML file cover this. `logging.format` takes `text` (the default) or `json`. `logging.level` is the lowest level that gets logged: `debug`, `info`, `warn`, or `error`, with `info` as the default.

The missing error text comes from `logging.errors`, which is `false` by default. Set it to `true` and the log includes the error messages of `4xx` and `5xx` responses. Those messages can quote a value the client sent, so client input can end up in your logs.

```yaml
logging:
  format: json
  level: info
  errors: true
```